**Payload of `workflow_run.created`**

`workflow_run.created` carries the details of a workflow run (an execution of an agent-written multi-agent program) that the agent has just started in Claude Managed Agents (beta). From this event on, track the run as open. It holds `workflow_run_id`, `name`, `description`, and `phases`, which is always present but may be empty. Any `description` the workflow omits is `null`.

```json
{
  "type": "workflow_run.created",
  "workflow_run_id": "wrun_01J8XkN5uT3vHpLqRfWdY2",
  "name": "Find change-of-control clauses",
  "description": "Reads each contract and lists those that have the clause.",
  "phases": [
    { "id": "wrph_01Kd3b7c9", "name": "Reconcile the findings", "description": null }
  ]
}
```